**Cleaning up empty read-only files after a Claude Code sandboxed command**

On Linux and WSL2, 0-byte read-only placeholders, also called sandbox mask files, sometimes stay in a project once a command in Claude Code's Bash sandbox has finished. They should be removed, because a leftover can prevent a file or folder of the same name from being created. Before deleting them, go to the folder in which the session was started and run `claude doctor` there.